**Which Zoom skills to load, and in what order**

Tomasz is building an internal tool that reads a colleague's Zoom request and decides which instructions to load first. He wants a rule he can predict.

The REST + webhooks chaining guide in the partner-built Zoom plugin (Anthropic's knowledge-work-plugins repository) defines one in TypeScript. `chooseRestWebhookChain(query)` returns a `SkillChain` with two fields, `selectedSkills` and `executionOrder`, and both hold the same list. After testing whether the query needs REST or webhooks, it builds that list:

```ts
const selectedSkills = ['zoom-general'];
if (needsRest || needsWebhook) selectedSkills.push('zoom-oauth');
if (needsRest) selectedSkills.push('zoom-rest-api');
if (needsWebhook) selectedSkills.push('zoom-webhooks');

return {
  selectedSkills,
  executionOrder: selectedSkills,
};
```

`zoom-general` always comes first. `zoom-oauth` follows whenever either kind of work is needed, so it precedes the REST and webhook skills. A request needing both yields `zoom-general`, `zoom-oauth`, `zoom-rest-api`, `zoom-webhooks`; one needing neither yields `zoom-general` alone.